**Q: Right now my script downloads a picture from our website, saves it, encodes it, and only then sends it to Claude. Feels like a lot of steps. Am I overdoing it?**

For a picture available at a web address, yes. The Claude API offers a URL source that passes just the address, so your Python code skips reading and encoding the file:

```python
{"type": "image",
 "source": {"type": "url", "url": "https://example.com/image.png"}}
```

Base64 encoding is the pattern for an image stored as a local file. You read the bytes, encode them into a string, and send that string inline:

```python
{"type": "image",
 "source": {"type": "base64", "media_type": "image/png", "data": image_data}}
```

Pick by where the image lives: a file on disk gets a base64 source, and a web address gets a URL source. Both blocks go in the user message's `content` list for `client.messages.create`.